**Moving off Claude Sonnet 5 to swap tools between turns**

A team whose agent runs on Claude Sonnet 5 cannot add or revoke tools between turns while keeping the cached prefix. Switching to Claude Sonnet 5.5 or 5.6, or to Claude Haiku 5.5, makes it possible. Other options are Claude Mythos 5, 5.1 or 5.2, Claude Fable 5, 5.1 or 5.2, and Claude Opus 4.8, 5, 5.5 or 5.6. The capability in question is mid-conversation tool changes, a Claude API beta enabled by `inline-tools-2026-09-15` or `mid-conversation-tool-changes-2026-07-01` (only the second on Bedrock Mantle and Vertex).